# Decision Guide: MCP Working Group or Interest Group?

The Model Context Protocol (MCP) community runs two types of collaborative group. SEP-2149 (created 2025-01-15, status Final, kept as a historical record of the accepted design) separates them by what they produce. One reason for writing it was that participants did not always see the difference, so their expectations about outputs and commitment were mismatched. People were also unsure who should participate, what levels of involvement existed and how to get more involved, and groups lacking explicit boundaries could drift into other groups' areas or past their mandate.

| | Working Group (WG) | Interest Group (IG) |
| - | - | - |
| Main activity | Producing concrete deliverables | Discussion and knowledge-sharing around a topic area |
| Outputs | SEPs (Specification Enhancement Proposals), reference implementations, code | Problem statements, use cases, recommendations |
| Active contribution | Expected | Expected |
| Leadership title | Lead (one or more) | Facilitator (one or more) |
| Additional leader requirement | 2-3 hours per week for WG activities | Only the requirements shared by all Leads and Facilitators |

**A Working Group fits** when you want to help write a SEP, build a reference implementation or contribute code.

**An Interest Group fits** when the work is to identify problems and gather requirements, for example by collecting use cases on a topic and turning them into recommendations.

**Neither type is defined as passive.** An IG emphasizes discussion, yet active contribution is expected there just as it is in a WG.

**If you hope to lead**, account for time. The 2-3 hour weekly commitment applies to WG Leads, on top of the requirements that they share with IG Facilitators.